**Warnings the agent must read before the problem appears**

An agent may fail to notice that a non-obvious issue has come up, which means it may miss the cue to open a separate reference file about it. Agent Skills does allow such a file to hold these warnings, as long as the skill states when to load it. The recommended choice is to have the agent read them ahead of the situation, so a skill's gotchas, its concrete corrections to likely mistakes, are kept in the main `SKILL.md` file.